On his first day maintaining a colleague's morning-summary bot, a platform engineer goes looking for where everything is defined and finds no application code to deploy. The Daily brief quickstart in anthropics/claude-quickstarts keeps its definition in `agents/daily-brief/`, as six resource files for Claude Managed Agents:

- one agent (`agent.md`), which holds the run steps
- one environment (`environment.yaml`), the sandbox
- two memory stores, one for preferences and one for state
- one vault (`vault.yaml`), the container for credentials
- one deployment (`deployment.md`), which holds the cron schedule

The command `ant apply` reconciles all six. The files are commented for a first-time reader, and the project's convention is to keep those comments in sync whenever a field changes.